A program lead at a small biotech company already works in Claude and wants to know whether any add-on there is made specifically for biological research. Her team's two concerns are finding drug candidates faster and lowering the risk that a clinical trial goes wrong.

The Claude marketplace has a plugin aimed at that work: Owkin, listed at claude.com/marketplace/plugins/owkin. The listing opens with its purpose, "Interact with AI agents built for biology." It also describes the company behind the plugin, saying that Owkin builds AI agents for biology to accelerate drug discovery and de-risk clinical trials. Those two stated aims match the two concerns of her team, though the description is Owkin's own account of its work.

Her next step is to open the Owkin listing in the Claude marketplace, since the plugin is the way to interact with those biology agents.